**Paycor WISE Assistant: tool list**

The Paycor WISE Assistant plugin, which connects Claude to Paycor's workforce intelligence experience, provides six tools. In the order that the Claude marketplace listing gives them, they are:

```
ask_wise
create_wise_upload_ticket
get_wise_file_status
upload_wise_file
upload_wise_workbook
get_wise_workbook_status
```

Every one of the six names contains the word `wise`, matching the name of Paycor's AI-powered WISE Assistant.